The Open Targets connector for Claude involves two licenses. The Open Targets Platform data that it makes available is marked CC0 1.0, which dedicates the data to the public domain and lets downstream users consume it without restriction, so both academic and commercial use are allowed. The code of the connector is licensed separately, under Apache 2.0.